**Q: New to skills here. Does the applying-brand-guidelines one in claude-cookbooks give Claude an actual procedure, or only a pile of style rules?**

Alongside the style rules, the example skill has an Application Instructions part with six numbered steps for creating any document. First, start with brand colors and fonts. Second, apply the appropriate template structure. Third, include the logo on the first page or slide. Fourth, use consistent formatting throughout. Fifth, review the document against brand standards. Sixth, ensure a professional appearance. The colors, fonts, templates and logo rules that these steps rely on are defined earlier in the same SKILL.md file for Acme Corporation, the made-up company that serves as the skill's sample brand.